When a team wants production agents running in the cloud to reach its system, Anthropic's April 22, 2026 advice is to build one kind of integration and design it well. Anthropic says each integration of this kind strengthens the ecosystem, so builders maintain fewer bespoke integrations and face fewer edge cases on their own. The recommended integration is a server for the Model Context Protocol (MCP), the protocol that serves as a common layer between agents and services.